A Claude for Government administrator who wants members to be unable to choose any folder as a Claude Desktop project folder can do so without ending Claude's work in Chat and Cowork. In those two modes, Claude keeps working in folders it makes for itself within its sandbox. The control for this is on the admin portal's **Config** page: open **Allowed workspace folders** in the Sessions and access category and check **Block all workspace folders**.